**Q: Easiest place for our EFS bucket is the dev account, where most engineers can create IAM roles. Any downside?**

A real one. In the AWS account that hosts a customer-owned storage bucket for Enterprise Frontier Safeguards (EFS, in beta), permission to create IAM roles is enough for a person to read your Transcripts and Safety Case files, delete files, and cut off Anthropic's access. Wide Amazon S3 and AWS KMS permissions give someone the same three abilities.

In your dev account, that describes most of the engineers. An account that holds other buckets or other teams is allowed, but Anthropic recommends a dedicated account that holds only this bucket and that no other Anthropic organization has used for customer-owned storage.